# Tutorial: Warming Claude's Prompt Cache When a Python Worker Boots

This tutorial adds one call to a worker's boot sequence so that the first real user does not wait for a cold cache write. Prompt caching on the Claude API stores a prefix that ends at a `cache_control` breakpoint, and pre-warming writes that prefix ahead of traffic.

**Step 1: add the call.** With the Python SDK and Claude Opus 5.6:

```python
client.messages.create(
    model="claude-opus-5-6",
    max_tokens=0,
    thinking={"type": "adaptive"},
    output_config={"effort": "high"},
    system=[{
        "type": "text",
        "text": SYSTEM_PROMPT,
        "cache_control": {"type": "ephemeral"},
    }],
    messages=[{"role": "user", "content": "warmup"}],
)
```

**Step 2: replace the example settings.** The `thinking` and `output_config.effort` values above are samples. Copy whatever the real requests send, because both settings are rendered into the prompt.

**Step 3: check the marker.** It sits on the last block that real requests share, which is the system prompt here and could be the tool definitions elsewhere. Keep it off the `"warmup"` message, and avoid top-level automatic caching, which would key the entry to that placeholder. Any non-whitespace string serves as the placeholder; it is read during prefill and never answered.

**Step 4: inspect the response.** With `max_tokens: 0`, the API runs prefill, writes the cache and returns immediately. Expect `content: []`, `stop_reason: "max_tokens"` and a populated `usage` block. Do not stream this call: `stream: true` combined with `max_tokens: 0` is an `invalid_request_error`.

**Step 5: account for the charge.** Zero output tokens are billed, but `cache_creation_input_tokens` carries the normal cache-write charge. The call pays for a write now to lower time to first token (TTFT) on the next real request. It can run at startup or on an interval.